Isolation in Claude Code, whether through the sandboxed Bash tool, the sandbox runtime, a container, or a virtual machine, limits which files a session can change and what it can reach on the network. It does not change what is sent to the model. Your prompts and the files Claude reads are transmitted to the Anthropic API or your configured provider with or without a sandbox.